Field names cause a small puzzle for a Go developer at a fleet-tracking company: the struct says `PlanInterest`, while the sales records use `plan_interest`. The struct will serve as the schema for Claude's structured outputs, the Claude Platform feature that makes a reply follow a JSON schema. In the Claude Go SDK's struct-as-schema feature, the fields carry `json` tags that pair each Go name with a JSON name.

```go
type ContactInfo struct {
	Name          string `json:"name"`
	Email         string `json:"email"`
	PlanInterest  string `json:"plan_interest"`
	DemoRequested bool   `json:"demo_requested"`
}
```

A pointer to a `ContactInfo` variable goes into `anthropic.BetaJSONOutputFormatParam{Schema: &contact}`, and the SDK generates and transforms the schema and unmarshals the response into the struct. Using a struct this way is in beta and requires `client.Beta.Messages.New`; the stable `client.Messages.New` takes a raw JSON schema.